Out of habit, a developer who has shipped many AWS CDK projects is about to type the usual deploy command in a fresh clone of anthropics/riv2025-long-horizon-coding-agent-demo, the archived coding agent demo from AWS re:Invent 2025. In this repository the habit causes trouble.

The Developer Onboarding Guide says to always deploy the infrastructure this way:

```bash
make deploy-infra
```

The make target automatically passes two context variables, which are settings that the CDK stack takes at deploy time. One is `vpcId`, which selects an existing VPC. The other is `agentCoreRoleName`, which must be `claude-code-agentcore-role`. According to the guide, running `cdk deploy` directly without context variables does two unwanted things: it creates a new VPC, and it attaches policies to the wrong role.